Business API Inbox for WhatsApp, a plugin by IniTech Software (TimelinesAI) for managing a WhatsApp Business API inbox from Claude, runs every action under the user's TimelinesAI permissions, according to its Claude marketplace listing. The listing also carries a warning about sending: "Messages are real, so check them before sending."